# Case review: four purchase problems in Claude Duet and who resolves them

In the Claude Duet research preview (waitlist; Pro, Max, and Ultra plans; US, India, Indonesia, Brazil, and Japan), purchases can be paid with Link, Stripe's digital wallet, or Shop Pay, Shopify's wallet. Both are exclusive to Claude Duet for now, and users connect them in Claude Duet rather than in the connectors directory. Claude Duet is designed to request approval ahead of each purchase, and every purchase gets a one-time card that is valid for nothing else. When something goes wrong afterward, the type of problem determines the contact.

**Case 1: A desk lamp hasn't arrived.** Delivery belongs to the store that sold it. So do order status, returns, and product refunds.

**Case 2: A Link charge looks wrong.** The buyer selects "Get help" in the Link app or visits Link support at https://support.link.com/topics/link-agent-wallet. Link account problems follow the same route.

**Case 3: The Shop Pay account has a problem.** Shop support handles it, along with any issue over a Shop Pay charge.

**Case 4: The buyer wanted the black lamp, and Claude Duet chose the white one.** When Claude Duet selects a product, store, or option other than the one intended, the contact is Claude support.

Separately, the buyer in any of these cases can give feedback about Claude Duet without leaving the conversation. A plain-language message is enough, for example: "Please report this: I asked for the black lamp and you chose the white one." Claude Duet forwards the report to Anthropic's team.